An event producer is preparing a pitch for an evening product launch and wants slides that feel dramatic rather than plain. She is looking for a ready-made look with dark purples and a hint of outer space.

Midnight Galaxy matches that brief. It is one of the themes in the theme-factory skill, which lives in Anthropic's anthropics/skills repository on GitHub. Skills are folders of instructions, scripts and resources that Claude loads dynamically to improve performance on specialized tasks. The theme is described as "A dramatic and cosmic theme with deep purples and mystical tones for impactful presentations."

To read its full definition, she opens this file in the repository:

```
skills/theme-factory/themes/midnight-galaxy.md
```

The file lists the theme's color palette, its typography and the kinds of work it suits best.